**Must I build the desktop environment from scratch before trying computer use?**

*I've got an afternoon and want to see Claude operate a screen before I design anything.*

Start from the reference implementation instead. The `anthropics/claude-quickstarts` repository on GitHub has a directory called `computer-use-demo`, which is a complete Docker-based implementation for getting started with Claude's computer use tool:

```
https://github.com/anthropics/claude-quickstarts/tree/main/computer-use-demo
```

A ready-made setup helps because computer use is a client-side tool. Claude requests actions such as screenshots, clicks and typing, and your application has to run every one of those calls in an environment you control. While experimenting, review Claude's actions and logs, since jailbreaks and prompt injection can affect computer use, including through instructions embedded in webpages or images.